A research technician on a shared network has had large downloads fail overnight before, and he dislikes matching dozens of read files to samples by hand.

The GEO/SRA workflow in the nextflow-development skill of Anthropic's bio-research plugin deals with both chores. FASTQ files, which hold the raw sequencing data, are downloaded with parallel transfers and auto-resume. Existing files are skipped, so re-running the command resumes an interrupted download:

```bash
python scripts/sra_geo_fetch.py download GSE110004 -o ./fastq \
    --subset "RNA-Seq:PAIRED" --parallel 6
```

The next stage generates a samplesheet compatible with nf-core pipelines. It maps SRR accessions to the downloaded files, pairs the R1 and R2 reads, and assigns conditions to samples. In the workflow's GSE309891 example, 12 samples come to 24 files (R1+R2). Once the samplesheet exists, the work passes to nf-core pipeline execution, continuing at Step 1 of the skill's main workflow.